Raj runs a pilot at a retail chain and wants to compare staff feedback from before and after model routing was switched on in unified Chat and Cowork for store managers. Nobody wrote down the date, so his survey results can't be split.

The Claude Compliance API activity feed supplies it. `org_model_router_updated` records that an administrator turned the model router for unified Chat and Cowork on or off for an organization or a role:

```
GET /v1/compliance/activities?activity_types[]=org_model_router_updated
```

The boolean `enabled` field says whether the router is now on for the organization or role identified by `principal_type` and `principal_id`. Raj finds the store managers' record with `enabled` set to `true` and reads `created_at`. One exception applies: when the router is selected for the built-in Admin role, or the built-in Owner and Primary Owner roles, `enabled` is false, and `enabled_for_admins` or `enabled_for_owners` shows the selection.